Two errors help diagnose a failed attempt to control plugin access in the Claude Enterprise Plugins API. A `400` results when the last path segment is neither the word `organization` nor an `rbac_group_` ID; valid group IDs come from `GET /v1/organizations/rbac_groups` with scope `read:rbac_groups`. A `404` results when the plugin belongs to a member, because member-owned plugins use shares and only organization-owned plugins hold these settings. That last segment is called `{target}`, and the endpoints involved are the installation settings endpoints at `/v1/organizations/plugins/{plugin_id}/installation_settings/{target}`.